**Admin runbook: restoring Claude Code access for your organization**

Use this runbook when a developer forwards a Claude Code error that points at an organization admin. Match the wording, then take the listed action.

**Ticket A: "Claude Code has been disabled for your organization. Contact your organization administrator."**

An admin archived the Claude Code workspace of your Console organization. As a result, Claude Code is unable to create an API key when someone signs in through the Console.

1. Contact Anthropic support (support.claude.com) and ask them to turn Claude Code back on.
2. Wait until support has done so, then have the developer sign in again with the option that creates an API key.
3. Expect a new Claude Code workspace. The first sign-in that creates a key also creates that workspace, and the previous spend limits and settings do not carry over.
4. Set spend limits and the other workspace settings again on the new workspace.

**Ticket B: "Your organization has disabled Claude subscription access for Claude Code."**

Enable Claude Code access for the organization. If you cannot find an option to enable it, contact Anthropic support at support.claude.com. The developer also has an alternative: authenticating with a Console API key in place of the subscription.

**Ticket C: "Your organization has disabled API key authentication."**

This message, shown by Claude Code v2.1.169 and later, follows from a Console admin turning off key authentication. Developers can switch to their claude.ai accounts. When someone needs API key authentication for automation, the request comes to the organization admin, who re-enables it in the Console.